**Q: I've always understood that canceling the future from an async call in Anthropic's Java SDK is cosmetic, since the HTTP request just keeps going. Still true?**

That described the behavior before version 3.19.0 (2026-12-09) of the Anthropic Java SDK, when the request ran to completion in the background. Version 3.19.0 changed it: canceling the `CompletableFuture` returned by an asynchronous API method aborts the HTTP request in flight, sends no further retry, and closes a response that still arrives.

Two limits apply. The behavior needs Java 9 or later. It also depends on cancellation specifically: `orTimeout` and `completeExceptionally` still leave the request running. If you rely on either of those to give up on a call, the underlying request has not been aborted.